Two services at a grant-writing startup call Claude. The older one has a tidy loop that resends a declined request to a second model, and Rafael plans to paste that loop into the newer one. While reading the newer service's request, he notices that it turns on Resumable Messages.

That detail changes the procedure. On Claude Platform, a declined request returns `stop_reason: "refusal"`, and the plain client-side retry sends the same request to each model in a list, such as `claude-haiku-5-5` and then `claude-sonnet-5-5`, until one doesn't refuse. When the refused request has Resumable Messages turned on, that loop is not the one to use. The separate guidance titled "Refusals and fallback with Resumable Messages" applies in its place.

Rafael leaves the older service as it is, because its requests don't enable the feature, and builds the newer service's refusal handling from that guidance.